Before comparing eval scores across versions of a Claude-powered app, check what the harness does when infrastructure fails. Some harnesses report an error, while others grade the case as zero, which makes it resemble an ordinary wrong answer in the totals. Transcripts expose the second kind through empty outputs, exhausted retries or a stall ceiling being hit. A rule for treating these cases is decided first, and the comparison comes after. In `/claude-api hillclimb` they are called scored-in zeros and are sorted into harness / infra.